**`parent_organization_child_attached`**

An activity of this type in the Claude Compliance API feed (`GET /v1/compliance/activities`) means that an organization was attached to a parent organization. Two string fields describe the link. `attached_organization_uuid` holds the UUID of the organization that was attached, and `parent_organization_id` names the parent organization that it joined, in a form such as "parent_org_01HX...".